**Our last MCP tunnel upgrade left some old images running. What did we miss?**

*We host the Claude Enterprise MCP tunnel stack's images in a private registry, and we built custom ones that include our forward proxy's CA.*

Most likely you kept the old pins. An upgrade leaves in place any digests that you pinned earlier, so images built for a forward proxy don't move to the new release by themselves.

Two jobs come before every upgrade:

1. **Private registry:** Copy the new release's images into your registry.
2. **Forward proxy images:** Build them on the new release by repeating the five steps that add the forward proxy's CA to the images, and pin the resulting digests.

A deployment like yours, with both, does both jobs each time.